This `helm upgrade` command rolls changed settings into self-hosted Claude Managed Agents on Kubernetes:

```bash
helm upgrade cma-server kubernetes/server/chart --namespace cma-server --wait
```

Add every values file and `--set` value now in use. Run it from the top directory of the archive for the release you have installed, never a newer one. The chart deploys its own release's image unless your values set `image.tag` or `image.reference`. A newer archive can therefore upgrade the servers and the database without the backup that an upgrade calls for.